"Delete" is the option that removes a single conversation in Claude's consumer products, such as Claude Free, Pro and Max. It takes three steps to use. First, navigate to the conversation. Second, click the name of the conversation at the top of the screen. Third, select "Delete" from the options that appear. Commercial products such as Claude for Work have separate instructions.